**Writing unit tests for my handler of Anthropic's bucket webhooks. Besides failed-then-recovered, which sequences should I simulate, and how soon does the recovery one show up?**

Add two fixtures, since either customer-owned storage event can be missed:

* `external_storage.recovered` with no `external_storage.failed` ahead of it
* `external_storage.failed` twice in a row

Your handler should accept both without treating them as errors.

On timing, `external_storage.recovered` usually arrives within minutes of the next daily check that passes. The clock starts at Anthropic's once-a-day check rather than at your fix, so the event can come a day or more after the change in the bucket. These events belong to organization webhooks, a beta feature on the Claude API, and there's no test event for them.